An MCP task on a remote server continues to run after the user exits Claude Code. Resuming the same session picks the task up again. MCP tasks are tool calls that an MCP server runs as tasks and that Claude Code places in the background; Anthropic announced them as a public beta on Nov 6, 2026.